**Questions and answers: WebSocket MCP servers in Claude Code**

*What is a WebSocket MCP server?*
It is a remote Model Context Protocol (MCP) server that keeps a persistent bidirectional connection with Claude Code.

*When is HTTP the better choice?*
Three needs point to an HTTP server in place of WebSocket: OAuth, the `claude mcp add --transport` flag, and MCP events.

*How do I add one, given that `--transport` doesn't accept `ws`?*
Describe the server in JSON with `"type":"ws"`. The entry can go in `.mcp.json`, or you can pass it to `claude mcp add-json`:

```bash
claude mcp add-json socket-server \
  '{"type":"ws","url":"wss://mcp.example.com/socket","headers":{"Authorization":"Bearer YOUR_TOKEN"}}'
```

*How does authentication work?*
Headers are the only mechanism. A static token belongs in the `headers` object, as the `Authorization` value above shows. For a token generated at connect time, use `headersHelper`.

*The vendor's instructions are for Claude Desktop or Cursor. Can I still use them?*
Yes, because MCP servers aren't tied to one client. Look for a URL, which indicates a remote server, a launch command, which indicates a server on your machine, or an `mcpServers` JSON block, which is configuration for another client's settings file. A `wss://` URL is the case that calls for the WebSocket command above.

*Which scope receives a server added from those instructions?*
Local scope receives it by default, whether the input was a URL, a launch command or a JSON block. Include `--scope project` or `--scope user` in the command to write to project or user scope.